**I figured only the entry tier on Claude Platform on AWS has a spending ceiling, and that it's a rolling 30 days. Right?**

Neither part is right. Start, Build, and Scale, the usage tiers on Claude Platform on AWS, each carry a monthly spend cap, and usage is counted over the calendar month.

Once your organization's usage reaches its tier's cap, API requests fail with HTTP 429. Sending the request again won't get through: retries keep failing until 00:00 UTC on the first day of the next month, or until the organization moves up a tier. To raise the cap, or to get back in before the new month starts, request a higher tier. The **Request higher limits** form on the Claude Console **Rate limits** page is one way to ask.